**How to run the comparison stages of a measured latency search for a Claude workload**

These steps apply once the plan for a Claude API latency search is agreed, the baseline (your current setup) has been run and the decision rules are written. They take the search from the first candidate to the reported numbers.

The unit of measurement throughout is a pass. In a pass, a set of configurations runs over the same tasks, interleaved, and the baseline is always one of them. A full pass covers your entire eval apart from any tasks you have set aside.

1. **Measure caching, then sweep.** Caching goes first. Then vary model, effort and thinking together. One combination of those three is a configuration.
2. **Test the remaining changes.** Give every other change one measurement of its own. Then take the strongest configurations and try combinations on them, meaning sets of changes switched on at the same time.
3. **Pick two results.** One is the best option that costs no more than you pay today. The other is the best option that fits within the cost limit per task.
4. **Take each kept change out once.** The difference that its removal makes tells you that change's share of the improvement.
5. **Re-run both results in a fresh pass.** The figures from this last pass are the ones that go in the report.

With those fresh figures in hand, the person who owns the workload makes the decision.